**Why would zero data retention treat a fast request the same as a normal one? It's priced differently, so I expected different handling.**

The price differs, but the endpoint doesn't. Fast mode on Claude Platform is the same Messages API endpoint, `/v1/messages`, running with faster inference. A request opts in by adding `speed: "fast"`, which buys up to 2.5x higher output tokens per second at premium pricing. Zero data retention (ZDR) applies regardless of the speed setting, so adding or removing that field does not alter whether ZDR covers the request.

Fast mode's ZDR status is eligible, with one qualification: restrictions apply to Covered Models. If the model that you call is a Covered Model, check those restrictions instead of reading "eligible" as unconditional.